Halfway through an experiment, Diego switched branches in a Claude Desktop Code session and chose to throw away his work in progress. A few minutes later he realized that one of the newly created files, a test script, was worth keeping.

Whether he can get it back depends on the app version. Claude Desktop v18.57950.1 (2026-12-08) changed Discard, the option offered when switching branches in Code, to move new files to the Trash instead of deleting them. On that version, Diego should look in the Trash for his test script. On earlier versions, Discard deleted new files. The release note covered new files only, so it is the files that he created during the experiment that the change applies to.